**Worked example: building an estimating model from a drawing in Claude for Manufacturing**

Suppose a customer sends a drawing of a prismatic block with a bore, rounded corners, one threaded feature and a "break all edges" note. In the Claude for Manufacturing plugin, this goes to path C2 of step 7 in the `rfq-to-quote` skill, which uses the create-from-scratch operations listed in `cad-adapter.md`.

The estimator has an empty document open in Fusion. The step does not build there, because that document is the user's, and a replayed script has been observed putting geometry into one thought to be "empty". It creates its own document, named for the inquiry, line and revision, and reports the name:

```
<inquiry>_L<line>_<part>_R<rev>
```

A sketch on a named plane takes its dimensions from the drawing, each recorded with its view and zone. An extrude produces the main form. The hole/cut operation, which handles through, blind and counterbored features, makes the bore. A fillet rounds the corners, and the edges are read back to confirm that the right ones took the radius. The "break all edges" note becomes a chamfer set cited to that note. Finally, the bodies, bounding box and volume are read back and checked against a hand calculation from the drawing.

The thread falls outside what has been verified, which is prismatic features built from a drawing. The adapter's instruction to Claude is to build it if it works and state that it was not verified.

Once the estimator confirms the model, another caller of the adapter can use it: the CAM path of `quote-build`, which produces setups, operations, toolpaths and machining time.